**Q: Our remote MCP server is behind OAuth. I assume I have to sort out authorization in the MCP Inspector before my first connection attempt. What do I configure?**

Nothing needs to be set up in advance. Point the MCP Inspector at the protected HTTP server the same way as any other:

```bash
mcp-inspector --server-url https://api.example.com/mcp --transport http
```

The server's response is what starts authorization. When the server answers with HTTP status `401`, the Inspector runs the OAuth flow and then retries the connection. So the order is the reverse of what you expected: you connect first, the `401` triggers OAuth, and the Inspector makes the second attempt itself.